Jonas is writing an internal tool on the Agent SDK that loads a developer's Claude Code settings. He runs it from a subdirectory of a git repository and expects it to pick up the personal settings file at the repository root, because that is where Claude Code saved his approvals. The values don't show up.

The two look in different places. Claude Code, started in a subdirectory of a git repository, normally reads and writes `.claude/settings.local.json` at the repository root (exceptions include Windows and a root his user doesn't own). The Agent SDK's `resolveSettings()` helper reads `.claude/settings.local.json` from the starting directory.

For `resolveSettings()` to read the copy at the repository root, the starting directory has to be that root. From a subdirectory, the helper looks for the file in that subdirectory.